Sometimes Claude Code finds nothing in the current session to vouch for a git worktree, its isolated working directory, given where it was launched. You have up to two ways forward. If the worktree has a parent checkout, resume the session from there. Otherwise, or if you prefer, recreate the worktree and recover your work by hand from the existing directory, which isn't deleted. Claude Code marks this case with a message saying `it cannot be resumed or re-entered`.